**Sprint plan: cutting Claude API spend for a warehouse inventory agent**

The agent runs on the Claude API with a long stock-handling manual in its prompt and tools that adjust inventory counts. Three tickets cover the work.

**Ticket 1: prepare a scratch environment.** Prompt caching will be tested with a cache probe, a scratch script that sends one representative request twice, byte-identical, and prints the usage meters. The probe may execute the agent's tools, and these tools change stock records, so it must target a disposable copy of the data.

**Ticket 2: deliver the caching change with the probe.** The ticket is complete only when both the diff and the script are handed over. The developer who owns the agent then runs the probe on the code before the change and after it and compares usage. Both runs spend real tokens, so approval comes first.

**Ticket 3: review input for progressive disclosure.** Under this rule a request contains what the task requires, and the model retrieves anything further on its own. The candidate is the manual, which could move behind a tool or skill so that sections load on demand. Each technique of this kind has skip conditions, and the ticket closes without a change if either of these holds:

- Most calls consult most of the manual, in which case keeping it in the cached prefix is cheap.
- The eval shows misses on cases that hinge on rules the model now has to go looking for.

If the manual does move, prompt assembly has changed, and caching must be verified again from usage.